Priya maintains the logging layer for an agent that drives a web browser, and she wants one parser for every action record instead of one per action. In Anthropic's beta Messages API (`/v1/messages`), that works because each browser action in the `BetaBrowserToolUseBlock` union has the same outer shape: `type: "tool_use"`, an `id` string, a `name` such as `"read_network"`, `"find"` or `"left_click"`, `toolset_name: "browser"`, and an optional `caller` of type `BetaToolUseCaller`. The `caller` says which party invoked the call, either the model directly or a server tool on its behalf. The `input` is specific to each action, so her parser reads the shared fields first and then branches on `name` to interpret `input`.

```json
{
  "type": "tool_use",
  "id": "call_1",
  "name": "find",
  "toolset_name": "browser",
  "input": { "query": "search bar" }
}
```